**Q: What bookkeeping does a Python client need for a Claude Managed Agents session created with `async_tools={"type": "enabled"}`? And does it survive a redeploy?**

With async tools, the agent keeps working while its calls are open, so the client has to remember where each call stands. Anthropic's example Python client uses four collections:

```python
seen: set[str] = set()      # event IDs already handled
closed: set[str] = set()    # IDs of the calls that have a result
asked = {}                  # custom tool calls waiting for the echo of a confirmation
approved: set[str] = set()  # IDs of the calls that this client allowed
```

None of them survives a redeploy, because all four live in process memory. A client that must come back after a restart needs more than this code provides. Write each call's event ID before starting it, and its result before sending it, to storage that outlives the client.